The hiring-screener skill, part of Anthropic's Small Business plugin in the GitHub repository anthropics/knowledge-work-plugins, includes a reference on candidate communications. Its opening rule is that everyone who applied hears back. Messages are drafted in the business owner's voice and sent only with the owner's approval. Before drafting, Claude is told to read the shared voice profile. The reference explains that a hiring email sounding like a corporate HR department "from a four-truck company reads as fake, and candidates notice."